A ceramics teacher attending Code w/ Claude 2026 had never programmed a piece of hardware and wondered whether there was any hands-on activity she could manage. The Makers Station at the event had one, called "Build with Claude." Each participant worked with three things: an M5Stack Cardputer, a USB-C cable to connect it to a laptop, and Claude Code.

The participant's job was to say what to build, and the programming did not fall to her. She could describe an idea to Claude, and Claude would write the code and flash it over, meaning load the program onto the Cardputer. The Makers Station page invited people to try it out, then come back and make something else.